Jonas counts code reviews in a Claude Code pane he built. So far the pane only displays text, and he wants something to press, plus a row of tab names that show their keyboard shortcuts.

A mod's pressable control is `Button`, which is available on every surface and runs the `onPress` callback it is given. In a JavaScript `ui.render` hook he gets it from `$.ui.resolve(e)`. Here `addOne` and `showTabOne` are his own functions:

```javascript
const { Button } = $.ui.resolve(e)
Button({ key: 'more', label: 'Add one', onPress: addOne })
Button({ key: 'tab-one', label: 'One', hotkey: '1', plain: true, onPress: showTabOne })
```

The terminal draws them like this:

```text
[ Add one ]
1: One
```

The first has the default brackets. Setting `plain: true` removes the brackets and shows the hotkey, which suits tabs: a row of such buttons, with the mod tracking which one is active.